**Truncating an oversized lease versus summarizing it in pieces**

*My plan for a lease that's too long for Claude is to chop off the last third so the request fits. Is there something less destructive?*

Use meta-summarization, a chunking method for legal text that exceeds Claude's context window. The same method applies when several related documents, sent together, go over the limit. It has three steps:

1. Break the text into smaller, manageable chunks.
2. Send each chunk to Claude separately and collect a summary of each.
3. Combine those chunk summaries into a meta-summary, meaning one summary of the entire document.

Every part of the lease gets processed, so nothing has to be cut. Anthropic's Python example for the Claude API does this with Claude Opus 5.6 (`claude-opus-5-6`) and chunks of 20,000 characters.